**Why share my Claude forecasting skill with the rest of FP&A?**

I built a custom `/forecast-scenarios` skill in Claude for my own re-forecasts. My manager wants the other partners on it too. What do they actually get?

They get the standards you put into it. Your `/forecast-scenarios` skill holds your driver tree, your scenario sensitivities and your memo format, and all three travel with it when you share it.

The practical result is consistency across the team. Each FP&A partner runs the same model in the same way. Leadership, in turn, sees a single consistent set of scenarios, regardless of which partner owns the number being reviewed.